**Timeline of the 2026-10-09 support-desk run in single-agent-loop-kit**

The repository anthropics/single-agent-loop-kit records a run of its support-desk example in which the `diagnostics` subagent was turned into a tool call. A Claude Code session did the work and a person made the decisions at check-ins. The stages went in this order.

**Probe.** Two conversations ran before the baseline. They are kept in `results/probe/`, and the first token estimate rests on them.

**Baseline.** The system was run as it started. The session's `plan/PLAN.md` records this run along with the verdicts, the eval and its gaps, the break map and the one change, while `plan/inventory.tsv` gives the evidence for each subagent's verdict, one row apiece.

**First check-in.** After the baseline, the session reported two missing cases in the eval. No task had the serial number arrive on a second turn, and none used a serial number that does not exist. The person went ahead without them. They are now t18 and t19, and neither has been run on a real model.

**The change.** Only one change was made, and it was taken out of worklist order: `diagnostics` as a tool came before any fold, so the router was still a router. Its prompt forbids answering the customer, so the session added one sentence that let it ask for a serial number. The code is saved as `as-tool-diagnostics.diff`, which applies to the example as it is now.

**Second check-in.** This one did not settle on keep, fix or revert. It proposed four more repetitions of t01 and t10 on both variants, 16 conversations, and the person chose that.

**Decision.** The person kept the change, which stays on its branch. The worklist's other three items were not started.